# JSON outputs and strict tool use compared

The Claude API has two ways to hold Claude to a JSON Schema, and together they are called structured outputs. JSON outputs constrain the JSON that Claude returns. Strict tool use applies to a tool that sets `strict: true`.

## What they have in common

**Schema rules.** Each accepts standard JSON Schema with the same limitations, and they use the same grammar pipeline. Some rules and limits differ on Claude 5.5 and earlier models.

**Retention terms.** Both have qualified eligibility for zero data retention (ZDR), with restrictions that apply to Covered Models. The JSON schema alone is cached, for up to 24 hours since it was last used. Prompts and Claude's outputs are not stored.

**The way to express null.** OpenAPI's `nullable` is not JSON Schema. Write a type list instead:

```json
{ "type": ["string", "null"] }
```

A schema containing `enum`, `const`, or `allOf` needs a two-branch `anyOf`, with the original schema in one branch and null in the other:

```json
{
  "anyOf": [
    { "type": "string", "const": "archived" },
    { "type": "null" }
  ]
}
```

## Where they differ

Most keywords from outside JSON Schema, such as `nullable` or a custom `x-order`, return a 400 error. Whether one reaches the API depends on the path that the schema takes:

| Path | Nonstandard keywords |
|---|---|
| Python or TypeScript SDK helper for JSON outputs | Moved into `description` |
| Strict tool | Kept, so you remove them |
| Raw schema | Kept, so you remove them |

A schema class that works with the TypeScript helper for JSON outputs can therefore need manual cleanup before it is reused for a strict tool.